A genetic counselor is reviewing an intake note that says the patient's mother had a particular disease. She wants the structured output to keep that diagnosis off the patient's own problem list. The clinical-note-extract skill, published in Anthropic's anthropics/healthcare repository, tracks this with an assertion axis called `experiencer`, which records whose finding it is: `patient`, `family_member` or `other`.

In the skill's optional FHIR export, that axis decides which resource holds the finding:

```
experiencer != patient  →  FamilyMemberHistory.condition   (not Condition)
```

The mother's disease has an experiencer other than `patient`, so it is written to `FamilyMemberHistory.condition`, and no `Condition` resource is used for it. The rule is stated as "not patient", which means it covers any finding whose experiencer is someone else, including the value `other`.